An integration developer sees that her agent asked OpenShell for three new network rules in one submission but got only two IDs back. She wants to know where the third went. NVIDIA's OpenShell Policy Advisor guide (v0.1.2) explains that the 202 response to `POST /v1/proposals` on `http://policy.local` carries two arrays. `accepted_chunk_ids` holds one ID per operation the gateway accepted, and `rejection_reasons` holds one entry per operation the gateway refused at submit time. Together they account for every operation sent, so her third operation appears in `rejection_reasons`.

A refusal of this kind happens before any human review, which means no developer has looked at that operation. The guide tells the agent to fix the refused operations and resubmit them before it starts waiting on decisions for the rest.